Mid-conversation system messages carry operator instructions in the Claude API, on models that accept them, as entries in `messages`:

```json
{
  "role": "system",
  "content": "Plan mode is off. You can edit files."
}
```

A library, proxy or gateway should forward such a message in the position the caller gave it. On models with preserved thinking, lifting it into the top-level `system` parameter makes the thinking already in the conversation invalid.